**Q: Why did Anthropic build a vulnerability-scanning product at all?**

Anthropic's stated reason for Claude Security is that AI is compressing the timeline between vulnerability discovery and exploitation. In the public beta announcement, it said that the models of the time were already highly effective at finding flaws in software code, and that the next generation would be more capable still and particularly effective at autonomously exploiting those flaws. It urged organizations to prepare for a world in which working software exploits are much easier to discover. Anthropic said it believes the right response is to give defenders access to frontier capabilities in the ways most accessible to them, through Claude directly and through its partners.